**Do older Opus models differ in how they return mid-task commentary?**

*We have one chat front end serving Claude Opus 4.8 and Claude Opus 5. It prints whatever the model says before each tool call. Will either need special treatment when we adopt Claude Fable 5.2?*

They need the same treatment. Claude Opus 4.8 and Claude Opus 5 both deliver text between tool calls in `text` blocks, while Claude Fable 5.2 delivers it in progress-update `thinking` blocks, at most one ahead of each tool call.

To keep displaying it, set `thinking.display` on your Claude Fable 5.2 requests. The value `"updates"`, which is in beta, gives you the progress updates as text and keeps reasoning hidden. The value `"summarized"` gives you both. Your front end then renders the `thinking` blocks that have content and skips displaying the empty ones.